An amateur soccer league's app sends Claude 600 referee-training questions in one bulk job, each carrying the same long rulebook. The developer wants to avoid paying full price for that repeated text and expects every request after the first to reuse it.

Prompt caching works with the Message Batches API, and its discount can stack with the batch discount. Hits are best-effort, though, because asynchronous batch requests can be processed concurrently and in any order. Typical hit rates range from 30 percent to 98 percent, depending on traffic patterns.

To improve the odds, every request includes an identical `cache_control` block, shown here in Python as an entry of the `system` list:

```python
{
    "type": "text",
    "text": "<the entire league rulebook>",
    "cache_control": {"type": "ephemeral"},
}
```

The developer also shares as much cached content as possible across requests and keeps a steady stream of them, so that entries don't expire after their 5-minute lifetime.